At the end of each overnight run, Tomás, an operations engineer at a logistics firm, ticks off finished agent work in a spreadsheet. He would rather record it in the system itself with a single shell command against Anthropic's own API host.

Archive Session Thread, part of the Managed Agents beta on the Claude API, does this for one thread (an execution line within a session). With the session ID, thread ID and API key in environment variables, the curl command is:

```bash
curl https://api.anthropic.com/v1/sessions/$SESSION_ID/threads/$THREAD_ID/archive \
    -X POST \
    -H 'Content-Length: 0' \
    -H 'anthropic-version: 2026-10-21' \
    -H 'anthropic-beta: managed-agents-2026-04-01' \
    -H "Authorization: Bearer $ANTHROPIC_API_KEY"
```

The method is POST and there is no body. A successful call returns HTTP 200 with the thread object, whose `archived_at` field holds when the thread was archived and is null for a thread that is not archived.